Two properties named `Content` are initialized differently in the Claude API C# SDK. On a `SearchResultBlockParam`, `Content = [...]` is the syntax to use, just as `[...]` fills `MessageCreateParams.Messages`. On a `UserMessageParam`, the same bare brackets give compiler error CS9174, so the blocks go in an explicit `new List<ContentBlockParam>` from `System.Collections.Generic`.

```csharp
new UserMessageParam
{
    Content = new List<ContentBlockParam>   // bare [...] here is CS9174
    {
        new SearchResultBlockParam
        {
            Source = "https://docs.example.com/api",
            Title = "API Reference",
            Content = [new() { Text = "Rate limit: 1000 requests per hour." }],
            Citations = new() { Enabled = true },
        },
    },
}
```